Beta status and a plan requirement both apply to the Claude Tag API. Its beta header is `experimental-claude-tag-2026-10-21`, and it is available to Claude Enterprise organizations only. Scripts and Terraform configurations call this API to set how Claude behaves in Claude Tag. Claude Tag read-only mode, the organization setting that limits manual changes in claude.ai and Slack, is documented as part of the same API.